Claude Tag direct messages from members without a Claude account are available for a limited time and bill to the organization's usage balance. A Slack workspace member who hasn't connected an account can use Claude in a one-to-one DM during that period, which runs once per member and starts with their first DM that Claude answers on the organization's bill. The member's use of Claude in channels bills to the organization the same way, and one restriction toggle on who can use Claude governs both.